**How to page through a Claude Enterprise Analytics API cost report**

The Claude Enterprise Analytics API reports engagement, adoption, cost and usage data for Claude Enterprise organizations. These steps cover a client that reads a cost or usage report one page at a time.

1. **Set the version header.** Put the `anthropic-version` header in the client's shared request setup, because every request to this API must carry it.

2. **Encode lists with brackets.** A list parameter is repeated once for each value. A filter for two products looks like this:

   ```
   products[]=chat&products[]=claude_code
   ```

3. **Freeze the query before the first call.** A pagination cursor is the marker that tells the API where to continue. On the cost and usage endpoints, it belongs to the query that produced it. Keep `products[]`, `group_by[]`, `order_by`, the date range and all filters identical for the whole sequence.

4. **Start over when the question changes.** Sending an old cursor with any altered parameter gets a 400 error. Drop the cursor and request the first page of the new query.

5. **Pace the loop.** The default rate limit is 60 requests per minute. That allowance covers every endpoint in the API and applies to the organization, so other jobs in your organization draw on it too, even with their own keys. If 60 per minute is too few, talk to your Anthropic account team about adjusting the limit.

A simple way to satisfy steps 3 and 4 is to build the query string once, store it beside the cursor, and clear the cursor whenever the stored string is replaced.